No flag on a memory version says whether it is the latest. The way to find the version holding a memory's current content is to compare version IDs, which look like `memver_...`, against the one recorded on the memory itself. In the Anthropic Terraform provider, that recorded value is the `memory_version_id` attribute of an item returned by the `anthropic_beta_memories` data source.